**The `.claude/plugin-name.local.md` config file**

`.claude/plugin-name.local.md` is the user configuration file in the configurable-command template from the marketplace guide of plugin-dev's command-development skill. Its YAML frontmatter holds the user's settings. The Claude Code slash command first declares its defaults and then checks whether the file exists. When the file is absent, the defaults apply and the user is told to create it in order to customize.

```markdown
Default configuration:
- verbose: false
- color: true
- max_results: 10

Checking for user config: .claude/plugin-name.local.md
```